In Claude for Legal (anthropics/claude-for-legal), each agent is named for the workflow it runs, and the README describes agents as the most common surface. Its advice is to start with the agents that match one's own work. After that, users tune three things to how their team operates: the underlying skill, the practice profile (the `CLAUDE.md` file that every skill reads from), and the connectors.